**I thought every Windmill HR tool name used only underscores, like `feedback_query`. Is that true of the 1:1 tools too?**

No. The 1:1 tools in the Windmill HR connector for Claude mix hyphens and underscores:

```
one-on-one-events_next
one-on-one-events_query
one-on-ones_calendar_query
one-on-ones_create
```

Two begin with `one-on-one-events` and two with the plural `one-on-ones`. They relate to the connector's 1:1 feature, which creates recurring 1:1s, prepares and updates shared agendas, and checks upcoming meetings. The connector also lists three other tools, which use underscores only: `help_center_page_load`, `help_center_search` and `load_resources`.